`ListAccountUsage` and `ListAccountCost` are the IAM actions that authorize calls to the beta Usage and Cost Analytics API on Claude Platform on AWS. There, each request covers only the workspaces in the region of the endpoint it is sent to. Claude Models on Google Cloud (Anthropic managed) works differently: requests use the organization-level base URL, with the `usageAnalytics.list` permission for `/usage` and `costAnalytics.list` for `/cost`.